Token Weather, a Claude Code mod from the anthropics/claude-code-playground repository, updates a one-line band above the prompt after each turn. The band carries a weather icon and word for how full the context window is, the percentage used, the tokens used out of the window, a chart of the last 12 turns drawn with block characters, and the amount the last turn added. Its README gives this example:

```text
 ☂  Showers  67% of context  134.4k / 200k   last turns ▁▂█  ▲ +98.3k last turn
```